An engineer at an appliance maker asks Claude to write a full dishwasher service manual in one ordinary, non-streaming `messages.create()` call. To leave room for it he sets `max_tokens` very high. The script now dies with a `ValueError`, and he suspects a malformed prompt.

The prompt is not the cause. The Claude API's Python SDK contains a guard that refuses non-streaming requests it estimates will exceed about 10 minutes, and a large `max_tokens` is what sets it off. The guard exists because idle connections drop, which is a risk for a request that waits that long for a single reply. The refusal is raised as `ValueError`.

Streaming the request suppresses the guard, either with `stream=True` or through the `messages.stream()` helper. Explicitly overriding `timeout` suppresses it too. For the manual, `messages.stream()` followed by `get_final_message()` still delivers one complete response.